**Q: How big is monday.com's customer base, and what did the product do originally?**

More than 250,000 companies use monday.com to manage their work, according to an August 2026 claude.com article about the company's rebuild around Claude. Those customers range from small and midsize businesses to Fortune 500 organizations. The company launched more than a decade before that article appeared. At launch, its core product was a visual interface that helped teams automate workflows and manage projects. It has since rearchitected that product around a model in which humans and AI agents collaborate.